Suppose a prompt injection persuades an agent in Claude Managed Agents (beta) to write code that hunts for secrets in its sandbox. That code finds nothing usable, provided the secrets were stored in a vault, the credential store that Anthropic manages for you. Injection happens outside the sandbox, in proxies on Anthropic's side that attach the credential to traffic already on its way out. This boundary is intentional, and it holds unless a remote service returns the credential to the sandbox.